Kenji, a freelance developer, has been hired to build an automation that sorts a client's incoming support requests. He prefers writing code to arranging things by hand, and he wants to check and try out the result before handing it over.

The client runs n8n, so the n8n plugin for Claude fits the job. Its marketplace listing says users can create and test automations by talking to their n8n instance directly from Claude, and four tools serve that purpose. `create_workflow_from_code` creates a workflow from code. `validate_workflow` validates a workflow. For testing there are two tools: `prepare_test_pin_data`, which prepares pin data for a test, and `test_workflow`, which tests the workflow. Kenji's three needs of building from code, checking and trying out are therefore each matched by named tools in the plugin.